**Consistent hashing on `sessionId`**

Consistent hashing on `sessionId` pins each Claude Agent SDK session to one container in a pool. It is the way to scale long-running sessions across hosts: run multiple containers behind a load balancer and use the hash of the session ID to pick the target. A pinned session keeps reaching the same container, and so the same running `claude` subprocess. The pinning lasts until the session is evicted or the container restarts.